A marketing department wants Claude through the company's AWS account, and the endpoint team doesn't want to install the AWS CLI on sixty designers' Macs just so they can log in.

In Claude Desktop on 3P (the third-party inference deployment) with Amazon Bedrock, `inferenceBedrockSsoStartUrl` enables in-app AWS sign-in through IAM Identity Center, with no AWS CLI needed. It is a string key, available since version 1.6259.0, and it is set together with the SSO region, SSO account ID and SSO role name:

```xml
<key>inferenceBedrockSsoStartUrl</key>
<string>https://d-xxxxxxxxxx.awsapps.com/start</string>
<key>inferenceBedrockSsoRegion</key>
<string>us-east-1</string>
<key>inferenceBedrockSsoAccountId</key>
<string>123456789012</string>
<key>inferenceBedrockSsoRoleName</key>
<string>BedrockInference</string>
```

The team deploys all four keys in an MDM profile, where they need no user approval. Values delivered by a bootstrap server apply only after the user approves them, unless machine-scoped device management set that server's address; `trustBootstrapDelivery` overrides that default.